An allow rule has limits once Claude Code is in auto mode. It can't approve recognized `rm` and `rmdir` removals of critical paths, and it doesn't stop the classifier model from reviewing certain file writes. Symlinks change who decides. If Claude asks to write a path that isn't protected but the symlink check resolves it to a protected location, you are prompted. If the target is the file behind a symlinked settings file, a prompt can also replace classifier review. The locations that get this handling are what Claude Code calls protected paths.